**`unanswered` in AskUserQuestion annotations**

`unanswered` is a field in the per-question `annotations` of AskUserQuestion answers, added to the Claude Agent SDK for TypeScript in version 0.3.312. It takes one of three values: `skipped`, `replied_in_chat` or `dismissed`. A host should send the field only when the `system/init` message lists the `ask_user_question_unanswered_v1` capability.